The AI-Assisted Agent Generation Template, part of the agent-development skill in the plugin-dev plugin, offers four tips for wording the request in which a Claude Code plugin author asks Claude to generate an agent configuration. The first is to be specific in the request. The second is to include triggering preferences, that is, when the agent should activate. The third is to mention project context, and the fourth is to define output expectations.